**Design note: per-request metadata for a Claude Messages API dashboard**

*Goal.* For every call to `POST /v1/messages`, the dashboard records how the request was served and how many web tool requests it made. The data comes from the `usage` object of the response's Message object.

*Columns.*

| Column | Field | Values |
|---|---|---|
| Tier | `usage.service_tier` | `"standard"`, `"priority"`, `"batch"` or null |
| Speed mode | `usage.speed` | `"standard"`, `"fast"` or null |
| Searches | `usage.server_tool_use.web_search_requests` | number, default 0 |
| Fetches | `usage.server_tool_use.web_fetch_requests` | number, default 0 |

*Tier and speed stay separate.* Both fields can read `"standard"`, but they answer different questions. `service_tier` says which tier the request used. `speed` says which inference speed mode it ran in. One merged column would make `"standard"` ambiguous.

*Nulls are stored as nulls.* Either field can be null, and the dashboard doesn't substitute `"standard"` for a null value. `server_tool_use`, a `ServerToolUsage` object that counts server tool requests, can be null too, so the code tests it before reading the counters:

```python
def usage_row(usage):
    tools = usage.get("server_tool_use")
    return {
        "tier": usage.get("service_tier"),
        "speed": usage.get("speed"),
        "searches": tools["web_search_requests"] if tools else None,
        "fetches": tools["web_fetch_requests"] if tools else None,
    }
```

The function is plain Python and takes `usage` as a dictionary parsed from JSON.

*Streamed calls.* In a stream, the Message object arrives in the `message` field of the `message_start` event. The `message_stop` event is no use for this table, because `type` is its only field.